Claude Fable 5 brought advanced legal drafting within reach for Thomson Reuters, according to Anthropic's article of July 8, 2026. At that date the company was developing drafting capabilities for complex legal work, including motion drafting. CTO Joel Hron described these as filings professionals would otherwise "spend days or weeks perfecting," and he said the task "always required far too much context and precision" for earlier models.